Check `TUNNEL_TOKEN` early when an MCP tunnel on Claude Platform (research preview) won't connect. The token is a common cause in three situations: it is missing, it has expired, or it was copied incorrectly. Diagnosis begins in the logs of cloudflared, the component on the outbound connection to the tunnel edge. The other common cause to consider there is a firewall blocking outbound TCP/UDP on port 7844.